**Q: Error handling consistency in MCP matters a lot to my client. Is it on anyone's radar, or is the transport work only about stdio and caching?**

It is on the list. In the Model Context Protocol (MCP) roadmap updated 2026-11-16, the HTTP-Native Transport Unification and Hardening area prioritizes two deliverables, HTTP over stdio and caching. Beyond those, the maintainers want to look at three more topics: standardized error handling across all surfaces, capability scoping for tool lists after the Specification Enhancement Proposal SEP-2575, and providing servers with configuration options in a secure way. These three are topics to examine and are not among the deliverables prioritized for the period. Kurtis Van Gent and Nick Cooper are the area's Core Maintainers.